"I have the parent credential, so how do I tell the API which theater I mean?" asks a developer at a cinema chain whose ticket-support bot runs on Claude. Each theater is an enrolled child organization, and he is wrapping a generic log client to read one theater's signed history of access events.

That history is the Access Transparency transparency log, served through the Compliance API in beta to eligible customers. A parent-organization key selects the child by passing the `organization_id` parameter, and the child must be enrolled. His wrapper around a generic tlog-tiles client, one that supports ECDSA note keys, therefore sends three things: the `x-api-key` header, the `anthropic-version` header and `organization_id`. A theater's log is created when its first Access Transparency event is recorded after enablement, and until then every transparency log endpoint returns `404` for it.